Choosing where the prompt cache marker sits is optional for Ruby callers of the Claude API. A developer who cares about the exact spot sets `cache_control` on that specific block by hand. One who is content with the last cacheable block can let placement happen automatically. The Anthropic Ruby SDK offers that through a `cache_control:` argument at the top level of `messages.create`.

```ruby
message = client.messages.create(
  model: :"claude-opus-5-6",
  max_tokens: 16000,
  cache_control: { type: "ephemeral" },
  system_: [{ type: "text", text: long_system_prompt }],
  messages: [{ role: "user", content: "List the open questions" }]
)
```